# Frames in the srt-proxy decider protocol

Anthropic Sandbox Runtime's `srt-proxy` talks to its decider, the separate process that rules on requests, in units called frames. In version 1 of the protocol a frame starts with a 4-byte big-endian length. Exactly that many bytes follow, and they hold one JSON object in UTF-8. The object's `t` field says which message it is.

## Size

The ceiling for a frame is 1 MiB, with `body` as the single exception. That message exists because a decider may want to see a request body before deciding, which it asks for with a `need_body` verdict whose `max` lies between 1 byte and 32 MiB. The proxy answers with up to `max` bytes as base64 in `data`:

```json
{"t":"verdict","id":7,"action":"need_body","max":1048576}
{ "t": "body", "id": 7, "data": "<base64>", "cut": true }
```

The body travels in one frame, so 32 MiB in base64 can bring the frame to 44,739,302 bytes, about 42.7 MiB. The `cut` field is present when the body was longer than `max`. An allow or a deny must follow. During the time the proxy is reading the body, a deny is the only thing the decider may send for that request, and a second `need_body` for the same request breaks the protocol.

## Strict reading

Each of the following is also a protocol violation:

- bytes that are not UTF-8, or a lone surrogate in a string;
- content other than a single JSON object;
- a `null` in any position, or a duplicate key;
- a field that the message does not have;
- a header name that is not a lower-case token;
- a control character in a header value or reason, C1 controls included and tab excepted;
- an optional field sent as `false`, `""`, `{}` or `[]`.

An optional field with nothing to say is left out of the frame.